Picking a baseline for an agent on Claude Platform involves a check and a measurement. The check comes before you try any model: see whether it carries data retention requirements, as Claude Fable 5.2 and some other models do. The measurement runs on your own workload. For most agent workloads, the model to put through that measurement first is the newest Claude Opus model, left at its default effort.